**Q: I can see Claude Cowork pulling from the wrong source, but it's halfway through. From chatbots I learned to let it finish and then regenerate. Same here?**

Interrupt it now. Waiting until the response is done and then regenerating is most people's instinct from chatting, and it is one to resist in Claude Cowork. Cowork is built for course corrections, and the cost of a redirect is low.

Watch Claude's plan and progress as it works. When you see it going off track, whether through the wrong source, the wrong format or the wrong tone, jump in and tell it what to change. You don't have to wait for it to finish and start over. If the run is substantially off, you can also stop it, refine the prompt and start again.